**`actor_ids[]` query parameter**

`actor_ids[]` is an optional query parameter of the Claude API endpoint `GET /v1/organizations/spend_limit_increase_requests`. Its type is an array of strings, and it filters spend limit increase requests by requester. Each value is a tagged ID of the form `user_...`. The `-g` flag below stops curl from interpreting the square brackets in the URL.

```bash
curl -g "https://api.anthropic.com/v1/organizations/spend_limit_increase_requests?actor_ids[]=user_01WxYzAbCdEfGhJkMnPqRsTu" \
    -H 'anthropic-version: 2026-10-21' \
    -H "Authorization: Bearer $ANTHROPIC_API_KEY"
```